A freelance search consultant named Tobias has three clients with three different requests. One wants clearer articles, another wants to know whether Google's AI answers credit the site correctly, and the third wants help reading its reports. Before adding anything to Claude, he checks whether one plugin reaches all of these jobs.

The AEO & AI Overview Optimizer plugin from Automations.app, a set of 16 Agent Skills, names its range in its marketplace listing. The skills cover diagnosing visibility, answer-first content, original proof, attribution, inclusion and preview controls, Search Console AI reporting, query groups, analytics and editorial experiments. Tobias can match each client to an area: answer-first content for the first, attribution for the second, and Search Console AI reporting or analytics for the third. The listing's "Add to Claude" button adds the plugin.